At the end of each month, Dev, who owns a bike repair shop, finds a pile of unsorted charges from his business checking account and two credit cards. His supplier list is out of date, and the balances in his books rarely agree with what the bank sends him.

The Intuit QuickBooks Plugin for Claude addresses each part of that backlog. Dev first connects his bank and card accounts. Transactions can then be categorized and matched as they arrive instead of piling up. When a statement comes in, he can reconcile that account to it, which means checking that the books and the statement agree. The plugin also lets him keep four kinds of records current: the chart of accounts (the list of accounts in his books), products, customers and vendors.